A marketing analyst's team corrects Claude several times a week in their Slack channel, and nobody remembers to turn those corrections into lasting changes to its instructions.

A Claude Tag routine, which is a recurring instruction set in the channel, can sweep the channel's corrections into proposed skill updates. Skills are the instructions that teach Claude a tool or process, and here they live in a GitHub skills repository that Claude has write access to. Since Claude doesn't open skill pull requests unprompted, the analyst sets the schedule once:

```text
@Claude every Friday, review what you got wrong in this channel this week and open one PR to the skills repo with the fixes.
```

A person still reviews and merges each weekly pull request.